Evidence that never appears in the conversation cannot count toward a goal's verdict in Claude Code. If the condition concerns a file's contents or a command's result, the judging model can weigh it only once Claude has surfaced it, since that model does not call tools to open files or execute commands on its own. This limit belongs to the `/goal` evaluator, which receives the condition and the conversation so far when Claude finishes a turn.